**Q: Reran my Claude app's eval with no code change and as many cases flipped as between my last two rounds. Meaning?**

You are at the noise floor for the lever you have been pulling. This is the "variance" bucket in eval hill-climbing: pass/fail flips between identical-code runs are as large as the round-over-round delta, so the difference between rounds can't be told apart from run-to-run variation. Another content round won't shift failures of this kind. Report the best version so far, then choose between two options. You can raise the number of reps (repeated runs of the cases), or you can change the target you are optimizing.